**Lab exercise: unpack the transparency log's keys in Python**

In this exercise you download the keys that sign checkpoints (signed statements of the log's contents) in the Access Transparency transparency log, which is in beta, and inspect their encoding. You need a Compliance Access Key with the `read:compliance_activities` scope. A parent-organization key must also pass `organization_id`.

```bash
curl --fail-with-body -sS \
  "https://api.anthropic.com/v1/compliance/transparency_log/keys" \
  -H "x-api-key: $ANTHROPIC_COMPLIANCE_ACCESS_KEY" \
  -H "anthropic-version: 2026-10-21" > keys.json
```

The saved JSON has `type` (always `transparency_log_keys`), `origin` and `log_keys`. Each key entry holds `verifier_key`, `key_hash`, `fingerprint`, `algorithm` and `public_key`.

```python
import base64, hashlib, json

TYPE_ID = {
    "ecdsa_p256_sha256": b"\x02",
    "ml_dsa_65": b"\xff" + b"axt.anthropic.com/ml-dsa-65",
}

with open("keys.json") as f:
    keys = json.load(f)

for k in keys["log_keys"]:
    type_id = TYPE_ID.get(k["algorithm"])
    if type_id is None:
        continue
    origin, key_hash, b64 = k["verifier_key"].split("+", 2)
    assert base64.b64decode(b64).startswith(type_id)

    digest = hashlib.sha256(base64.b64decode(k["public_key"])).hexdigest()
    assert digest == k["fingerprint"]
    assert digest[:8] == k["key_hash"]
```

The first assertion tests the type identifier. A `verifier_key` reads `<origin>+<key_hash>+<base64 key>`, and its base64 part puts the identifier in front of the DER-encoded public key. ECDSA keys use the single byte `0x02`. ML-DSA-65 keys use `0xff` followed by the text `axt.anthropic.com/ml-dsa-65`.

The other two assertions hash `public_key`, which is a base64 DER `SubjectPublicKeyInfo`. The full SHA-256 digest is the 64-digit `fingerprint`, and its first 8 hex digits (4 bytes) are `key_hash`. The origin is no input to that hash, unlike the name-dependent Ed25519 key ID of the base signed-note format. Use `key_hash` to select a key, never to identify one.

The algorithm also fixes the signature form. An `ecdsa_p256_sha256` key produces an ASN.1 DER ECDSA P-256 signature over the SHA-256 of the checkpoint's note body. An `ml_dsa_65` key produces a FIPS 204 ML-DSA-65 signature over the note body itself, with an empty context string.